Did the workflow reach its end, get cut short, or break down? For a dynamic workflow run in Claude Managed Agents (beta), one field answers this, and handlers should switch on it first. Reaching the end shows as `completed`, though the work may still have fallen short. A stop by the agent and an archived session both show as `stopped`, with nothing in the event to separate them. A run unable to finish shows `error`. The field is `result.type` on `workflow_run.status_ended`. Include a default branch meaning "ended some other way", since the set of values can grow.